The Model deprecations page in the Claude Platform documentation records the lifecycle status and retirement commitments of every Claude model. Claude Haiku 4.5 has the status Active (legacy): it is still available, while Claude Haiku 5.5 is the current Haiku model. Its retirement commitment is that the model will be retired no sooner than October 15, 2026.